**Bundle Targets in Claude Tag: What the List Endpoint Returns**

A Claude Tag Bundle can be attached to Slack channels and Slack workspaces. The Claude API represents such an attachment as a Bundle Target, and the beta List Bundle Targets endpoint reads them back for one Bundle at a time:

```
GET /v1/organizations/claude_tag/bundles/{bundle_id}/targets
```

The path names a single Bundle. Its `bundle_id` parameter is a string holding the Bundle's identifier, and these identifiers begin with the prefix `capp_`. A value without that prefix is not a Bundle identifier.

Ownership limits what comes back. The endpoint lists only the Slack channels and workspaces that belong to the organization. When a Bundle is attached to something the organization does not own, no Bundle Target exists for that attachment, so the list has nothing to show for it. The result is therefore a record of a Bundle's attachments to owned channels and workspaces, and it can be shorter than the full set of things the Bundle is attached to.

Order follows the `created_at` field, newest first. The target with the latest `created_at` value opens the first page, and older ones follow.

A successful response carries two top-level fields. The first, `data`, is an array of `BetaClaudeTagBundleTarget` objects for the current page, kept in that same newest-first order. The second, `next_page`, holds either a string cursor pointing to further results or null when the page is the final one.